The `advisor` setting in a Claude Managed Agents (beta) `multiagent` block names a model that the session's primary thread can consult for guidance, and it needs no caching configuration. Prompt caching on the advisor's side of each consultation happens automatically. An enabled setting has exactly two fields, `type` and `model`:

```json
{"type": "enabled", "model": "claude-opus-5-6"}
```

The advisor server tool on the Messages API is configured differently, and the Managed Agents setting has no `caching` field. Advisor models are unavailable on Amazon Bedrock.